# Self-test: role-specific message types

These questions concern the Claude API SDK versions that send API version `2026-10-21`, where `MessageParam` and the beta `BetaMessageParam` are unions of user, assistant and system types.

**1. In TypeScript (`@anthropic-ai/sdk` v1), what is wrong with this line for a `BetaMessageParam`?**

```typescript
typeof message.content === "string" ? [] : message.content.map((block) => block.type);
```

`content` may be `undefined`. Write `Array.isArray(message.content) ? message.content.map((block) => block.type) : []`. Since `BetaMessageParam["content"]` admits `undefined` too, type user or assistant content as `BetaMessageContentParam`.

**2. Can a TypeScript class implement `Anthropic.MessageParam` in v1?**
No, and an interface can't extend it, because it is a union. Use one role's type, or an alias like `type StoredMessage = Anthropic.MessageParam & { id: string };`.

**3. Does a `List<ContentBlockParam>` work as system content in C# v13?**
It no longer converts, and neither does `List<BetaContentBlockParam>`. `SystemMessageParamContent` takes a string or `TextBlockParam` items. `BetaSystemMessageParamContent` takes a string or `SystemMessageContentBlock` items.

**4. What replaces `anthropic.NewBetaTextBlock("Be brief.")` as input to `NewBetaSystemMessage` in Go v2?**

```go
anthropic.BetaSystemMessageParamContentUnion{OfText: &anthropic.BetaTextBlockParam{Text: "Be brief."}}
```

`BetaSystemMessageParam.Content` is a slice of that union, which covers `text`, `tool_addition` and `tool_removal` blocks. Outside beta, `SystemMessageParam.Content` is `[]TextBlockParam`.

**5. Which block type goes into a system message in Java v3?**
`TextBlockParam`, not `ContentBlockParam`, as in `builder.addSystemMessageOfBlocks(List.of(textBlock))`. The content class is `SystemMessageParam.Content`, which `addSystemMessage` accepts. Beta blocks are `BetaSystemMessageParam.Content.SystemMessageContentBlock`, with `ofText`, `ofToolAddition` and `ofToolRemoval`.